The cold-start check in the `regulatory-legal` plugin's `cold-start-interview` skill (anthropics/claude-for-legal) reads `~/.claude/plugins/config/claude-for-legal/regulatory-legal/CLAUDE.md` and branches four ways:

- The file does not exist: start the interview.
- It contains `<!-- SETUP PAUSED AT: -->`: greet the user and offer to resume from that section.
- It has `[PLACEHOLDER]` markers but no pause comment: the template was never completed, so offer to start fresh or resume where the placeholders begin.
- It is populated, with no placeholders and no pause comment: skip setup unless `--redo` is given.